Thirteen steps, grouped into five phases, take an enterprise agent from idea to production and ongoing maintenance. In order, the phases are "Prioritize the use case," "Discover and design," "Build, evaluate, and prove it in production," "Go live," and "Sustain." When another use case comes along, it begins at Step 1 on the same platform. This structure is the playbook that Anthropic's forward deployed engineering team built and described on December 7, 2026, in "How Anthropic's engineers turn ideas into AI agents."